Anthropic's infringement-triage skill, in the ip-legal plugin of the claude-for-legal repository, tells non-lawyer users who need counsel to start with their professional regulator's referral service. That is the state bar in the US, the SRA or Bar Standards Board in England and Wales, and the Law Society in Scotland, Northern Ireland, Ireland, Canada and Australia, or the local equivalent. For US patents the attorney must be registered before the USPTO, and other jurisdictions have their own patent office registers. For trademarks, INTA maintains a worldwide directory of practitioners.